**Running independent MCP tools at the same time**

Fetching a project, its users and its tags can happen together when none of those calls relies on another's output. In a Claude Code plugin, that means issuing the MCP (Model Context Protocol) tools `mcp__plugin_api_server__get_project`, `mcp__plugin_api_server__get_users` and `mcp__plugin_api_server__get_tags` in parallel, waiting until all three complete, and then combining what they return. According to Anthropic's plugin-dev toolkit, Claude takes care of the parallel calling automatically. The toolkit's mcp-integration tool-usage guide names the pattern "Parallel Tool Calls".